`description` is one of the two required fields in the YAML frontmatter of an Agent Skill's `SKILL.md` file, and Skill discovery depends on it. Its text should cover two things: what the Skill does, and the specific triggers or contexts in which to use it. The wording should be specific and should include key terms. In the example below, the first sentence states the function and the second states the occasions for use.

```yaml
description: Generate descriptive commit messages by analyzing git diffs. Use when the user asks for help writing commit messages or reviewing staged changes.
```